The statistical-analysis skill is one file, `data/skills/statistical-analysis/SKILL.md`, in Anthropic's knowledge-work-plugins GitHub repository, where it belongs to the Data Analyst plugin. Its subject matter is descriptive statistics, trend analysis, outlier detection and hypothesis testing, together with guidance on when to be cautious about statistical claims. The file's front matter marks it `user-invocable: false`. The plugin that contains it is installed with these commands:

```
claude plugin marketplace add anthropics/knowledge-work-plugins
claude plugin install data@knowledge-work-plugins
```